A contractor is setting up sign-in for a veterinary clinic chain's scheduling connector, a remote MCP server that uses OAuth 2.0. Receptionists will use Claude in a browser, vets will use it on their phones, and the office manager uses Cowork. He has started a list with one blank line per app, expecting to look up a different return address for each.

One entry covers all of them. The hosted Claude apps, which are claude.ai on the web, Claude Desktop, Claude mobile, and Cowork, share a single fixed redirect URI, the address users come back to after they sign in. On the authorization server he registers exactly this value:

```text
https://claude.ai/api/mcp/auth_callback
```

Claude Code is the exception. It uses a loopback redirect instead of this URL, and the authorization server must accept that as well.